**Format rules for the `sub` value in Claude ID tokens**

`sub`, the claim that identifies a person's Claude account in an ID token from signing in with Claude (a Beta Service), is meant to be handled as an opaque string. Opaque means that the app reads no meaning or structure out of it and never parses it. Uppercase and lowercase letters are distinct in the value, and its length can reach 255 ASCII characters.